A bioinformatician supporting a cancer research group has found a promising dataset inside a large shared project. She has wasted time before on downloads that turned out to hold the wrong material, so she wants to see how the project is organized, what the files contain and where they came from before she fetches anything.

The Synapse.org plugin for Claude, listed in the Claude marketplace, is meant for this check on data held in Synapse. Its listing says users can "navigate project hierarchies and get detailed metadata and provenance to understand what datasets contain before you download." A project hierarchy is the nested structure of a project, metadata is the descriptive information about a dataset, and provenance is the record of its origin.

With the plugin added to Claude, she can move through the project, review the metadata and provenance, and then decide whether to download.